A playlist-curation service caps how often its model may ask a stronger one for help, at two times per request. On long requests, a third consultation comes back containing no advice at all.

In the Claude API advisor tool (beta, `betas=["advisor-tool-2026-03-01"]`), that cap is the optional `max_uses` field. A failed consultation still arrives as an `advisor_tool_result` block, but its `content` has type `advisor_tool_result_error` and carries an `error_code`. Exceeding the cap gives:

```json
{"type": "advisor_tool_result_error", "error_code": "max_uses_exceeded"}
```

The seven possible codes are `max_uses_exceeded`, `prompt_too_long`, `too_many_requests`, `overloaded`, `unavailable`, `execution_time_exceeded` and `model_not_found`. The service can log them in Python:

```python
for block in response.content:
    if block.type == "advisor_tool_result" and block.content.type == "advisor_tool_result_error":
        print("advisor failed:", block.content.error_code)
```